# Troubleshooting: gaps in Claude monitoring coverage

Each entry describes a blind spot and a Claude Compliance API integration that addresses it. The Compliance API is offered to Claude Enterprise plans and Claude Platform customers.

**Symptom: agents in Claude Code and Cowork are monitored, but chats are missing.**
Evoke Security's runtime threat detection and response for AI agents covers those two products. Connecting its Compliance API integration adds the Claude Enterprise conversation layer, joining chats, files, projects and activity events with endpoint telemetry inside Evoke's platform.

**Symptom: Claude use cases are scattered across separate views.**
Geordie AI, an agentic security and governance platform, takes its existing coverage of the Claude suite (Claude Code and Claude Cowork among it) and extends it over the whole Claude Enterprise deployment surface. Security and compliance teams end up with one coherent view and controls for governing it.

**Symptom: monitoring began after employees had already started using Claude.**
Forcepoint backfills historical activity as soon as its connector is deployed. For Claude Enterprise it ingests every conversation, file upload, generated content and user activity into a unified AI governance dashboard, where existing data loss prevention (DLP) and data security posture management (DSPM) policies apply to all Claude interactions.

**Symptom: controls differ between individual users and managed deployments.**
Glow reads the Compliance API activity feed to complete its view of AI adoption and security posture in the Claude workspace. It enables consistent governance across individual users, managed deployments and agentic integrations.

**Symptom: no prompts or responses arrive from a Claude Platform organization.**
This is expected. The Compliance API does not provide conversation content for the Claude Platform, only activity feed events.